The hardware store analogy is how Anthropic's December 19, 2025 article on skills and the Model Context Protocol (MCP) separates the two. A customer wants to fix a broken cabinet, and the store stocks wood glue, clamps and replacement hinges. MCP is like having access to the aisles. A skill is like the helpful employee who walks the customer through the repair, points to the right supplies and shows proper technique. Anthropic adds that Claude has to guess what the user wants when a skill's context is missing, and can follow the user's playbook when a skill is present.